**Q: I'm writing the client side of a Claude Managed Agents integration in C#. Will the `claude-api` skill help with the fiddly parts, like telling queued from processed?**

Yes. For Claude Managed Agents (beta), the `claude-api` skill documents five client patterns: the `processed_at` gate that distinguishes queued from processed, lossless stream reconnect, interrupt handling, file-mount pitfalls, and credential handling.

The fundamentals are written per language, and C# is one of them, along with Python, TypeScript, Go, Java, PHP, Ruby, and cURL. Those docs show how to create persistent agents, start sessions, stream events, and handle tool confirmations. The skill is an open-source Agent Skill bundled with Claude Code, and asking Claude to build or debug something with Managed Agents activates it automatically.